**When the authorization server needs its own tunnel route**

Suppose that your MCP server requires OAuth and its authorization server sits on your internal network. Or suppose that the authorization server filters callers by source IP and the allowlist doesn't admit Anthropic. In either situation, OAuth sign-in has to pass through the Claude Enterprise MCP tunnel, so you give the authorization server a route, meaning a named entry that points the tunnel proxy at it. Apart from authorization servers needed for sign-in, the only servers that belong among the routes are MCP servers that enforce OAuth.